A consultant bills clients by the length of each video call and wants his software to record when calls really began and how long they ran. Two Zoom webhook events, which are notifications Zoom posts to an app's endpoint, supply this. According to the meeting event reference in the partner-built Zoom plugin for Claude, `meeting.started` fires when the host starts the meeting and has the key payload fields `id`, `topic`, `host_id` and `start_time`. The `meeting.ended` event fires when the meeting ends, with `id`, `end_time` and `duration`. The plugin's sample handler copies these values into a `meeting` record that it looks up by `id`:

```javascript
case 'meeting.started':
  meeting.actual_start_time = payload.object.start_time;
  break;
case 'meeting.ended':
  meeting.end_time = payload.object.end_time;
  meeting.actual_duration = payload.object.duration;
  break;
```

The consultant's invoice can take its length from the `duration` field of `meeting.ended`.